`roles/claude.admin` is the IAM role used to enable the Compliance API in a Claude Models on Google Cloud (Anthropic managed) organization. Its holder opens the Claude Console from the Google Cloud console, goes to the Compliance page and turns on the **Compliance API** toggle. No Compliance Access Key or Admin API key is created. To read the Activity Feed, send requests with Google Cloud credentials to the base URL without the workspace, adding `/v1/compliance/activities` to the end.